An engineer on a platform team wants to chart how the volume of text his organization runs through Claude rose and fell over the past several weeks. He needs a trend in tokens, not a bill. In the Claude platform's beta organization Analytics API, the matching call is Get Token Usage Over Time:

```
GET /v1/organizations/analytics/usage_report
```

This endpoint gives token usage over time across a date range, which is the shape a trend chart calls for. One caution belongs in his notes: `usage_report` is marked Legacy in the API reference. The similarly named `cost_report` would not serve him, since it follows cost in USD over time, and it bears the Legacy mark too.